Replit chose Claude in early 2024 for its coding capabilities, and that decision has evolved into a partnership, according to Anthropic's Problem Solvers page. Under the arrangement, Anthropic brings Replit in on early research previews, Replit builds against what is coming, and when a new model ships, Replit ships the same day.